**Self-test: effort in the Messages API on three cloud platforms**

Setting `output_config.effort` on a Messages API request tells Claude how many tokens to spend: higher levels buy capability, and lower levels give faster, cheaper responses. The table shows, by model family, the versions that each platform lists for effort in the Messages API.

| Family | Amazon Bedrock | Amazon Bedrock (bedrock-runtime) | Microsoft Foundry (hosted on Azure) |
| --- | --- | --- | --- |
| Claude Fable | 5.1, 5 | 5.2, 5.1, 5 | none |
| Claude Mythos | 5.1, 5 | 5.2, 5.1 | none |
| Claude Opus | 5.5, 5, 4.8, 4.7 | 5.6, 5.5, 5, 4.8, 4.7, 4.6, 4.5 | 5.5, 5, 4.8 |
| Claude Sonnet | 5.5, 5 | 5.6, 5.5, 5, 4.6 | 5.6, 5.5, 5 |
| Claude Haiku | 5.5 | 5.5 | 5.5 |

1. **Which models appear in all three columns?** Six do: Claude Opus 5.5, Claude Opus 5, Claude Opus 4.8, Claude Sonnet 5.5, Claude Sonnet 5 and Claude Haiku 5.5.
2. **Where is Claude Sonnet 5.6 listed?** On Amazon Bedrock (bedrock-runtime) and Microsoft Foundry (hosted on Azure). The Amazon Bedrock Messages API list omits it.
3. **Does bedrock-runtime include everything in the Amazon Bedrock column?** It lacks one entry, Claude Mythos 5.
4. **Is the Azure column the full picture for Microsoft Foundry?** No. Microsoft Foundry (hosted on Anthropic) lists a longer set of models for effort.
5. **Which of the three list effort for the Messages API alone?** Amazon Bedrock (bedrock-runtime) and Microsoft Foundry (hosted on Azure).
6. **What is the data handling status of effort?** For `/v1/messages` with `effort`, the feature is eligible for HIPAA and eligible for zero data retention. The zero data retention eligibility carries restrictions for Covered Models.